**Q: I'm new to tracking federal regulations. With so many agency feeds out there, where should I begin?**

Start with the Federal Register API. The source catalog for the reg-feed-watcher skill, part of the regulatory-legal plugin in Anthropic's claude-for-legal repository, says to use it first because most federal agency documents flow through it. The endpoint, verified as of May 2026, is:

```
https://www.federalregister.gov/api/v1/documents.json
```

It is a JSON API, the structured format that the catalog rates best, and it is open, with no key or subscription needed. Coverage spans all federal rules, proposed rules, notices and presidential documents. Results include the abstract, the effective date, the comment deadline and the citation.